The consistency proof endpoint of the Compliance API, `GET /v1/compliance/transparency_log/consistency?from={size}`, belongs to the Access Transparency transparency log, which is in beta. Its proof shows that the latest log extends an earlier checkpoint you hold, a checkpoint being the log's signed statement committing to every entry so far. It takes two query parameters. `from` is a required integer giving the held checkpoint's tree size, valid from 1 up to the latest checkpoint's tree size; anything outside that range gets a `400`. `organization_id` is an optional string.